Sending citable documents to Claude without defining any tool requires a product that allows them in an ordinary user message. The same application might later add a retrieval tool and pass the documents back in a tool result. The Claude Messages API supports both arrangements for `search_result` blocks, so a developer can choose either the user message or the tool result as the carrier.